**`completed` with `unknown` in a plugin's `content_scan`**

`completed` with `unknown` is one of the content scan outcomes that the Plugins API can show in a plugin version's `content_scan` object. It is neither `pass` nor `warn`, so it blocks the version. The first action is to store a new version. If that version's scan also reads `unknown` and you have nothing to change in the files, contact support.